`POST /rest/api/3/issue/{keyOrId}/worklog` is the Jira Cloud REST API call that logs time on an issue, according to the API reference in the jira-api skill of Anthropic's claude-tag-plugins repository. Its body carries a duration in `timeSpent`, written as a string such as "3h 30m", a `started` timestamp, and a `comment`. The duration can be sent as `timeSpentSeconds` instead. The comment is in Atlassian Document Format (ADF), the JSON tree that Jira uses for rich text, shown here as a placeholder.

```
POST /rest/api/3/issue/{keyOrId}/worklog
{"timeSpent":"3h 30m","started":"2025-06-01T10:00:00.000+0000","comment":<ADF>}
```